Stopping a user-typed command from turning into a prompt is possible in Claude Code because there is a lifecycle point just as the command expands and before Claude receives the result. A hook (a user-defined handler that Claude Code triggers automatically) registered at this point is able to block the expansion. The event to register it on is `UserPromptExpansion`.